`user_location.country` on the Claude Managed Agents `web_search` tool has to be a country that the search provider supports. Otherwise the error message ends with `not a country the search provider supports`. It is one of three provider-dependent rejections, the others being an invalid IANA `timezone` and a listed domain that Anthropic's crawler may not access. They surface alongside domain-format violations, on agent create or update and on a session create or update that supplies `tools`.

```json
"user_location": { "type": "approximate", "country": "US", "timezone": "America/Los_Angeles" }
```